Elena has spent two hours with Claude Code on a build script and needs to reread what she asked about caching somewhere in the middle. Scrolling past pages of tool output to spot her own messages is tedious.

The transcript viewer, which she opens with `Ctrl+O`, has keys for hopping between her own messages. `{` jumps to the previous user prompt and `}` jumps to the next one, in the manner of vim's paragraph motion. A few presses of `{` take her back to the caching question.

If she forgets a key while in the viewer, `?` toggles the keyboard shortcut help panel. Both `?` and the `{` / `}` jumps require fullscreen rendering. Running `/tui` with no argument shows Elena which renderer her Claude Code session is using.